# Memo to a new teammate: our session-creation wrappers

Welcome. You'll be maintaining the small wrappers that create Claude Managed Agents sessions for our services. Managed Agents is a beta feature (header `managed-agents-2026-04-01`), and each wrapper has a switch for async tools, which the API controls with one session field.

Searching our repositories for that field takes three spellings:

| Where | Field name |
| --- | --- |
| Java and PHP SDKs | `asyncTools` |
| C# and Go SDKs | `AsyncTools` |
| Everywhere else | `async_tools` |

When the switch is off, make sure no wrapper serializes an empty value. The API answers this fragment with a 400:

```json
"async_tools": null
```

Either leave the field out of the request or send this instead:

```json
"async_tools": {"type": "disabled"}
```

Both routes give a session without async tools. You can't tell them apart from the response, which carries `{"type": "disabled"}` in each case, so our assertions compare against that value.

When the switch is on, creation can fail with status 400 and the error code `async_tools_unsupported`. Please log the message along with the code, because two different messages use it. One contains `does not support async tools`, and the other contains `is not available for this session`. A wrapper that needs a session regardless can repeat the request with the field omitted, which resolves either one. In the Go wrapper that means leaving out `AsyncTools`, and in the Java wrapper it means leaving out `asyncTools`.